**`max_permission` and `previous_max_permission`**

`max_permission` and `previous_max_permission` are optional, nullable fields on `cli_plugin_exec_policy_updated`, the Claude Compliance API activity that records an admin setting or clearing the per-op permission ceiling for a plugin CLI. `max_permission` holds the new value, one of 'allow', 'ask' or 'blocked', and is null when the policy was cleared. `previous_max_permission` holds the value that the op had before the change, from the same three options, and is null when no policy existed for the op. The activity comes from `GET /v1/compliance/activities`.